In a Claude Tag rule event, `ports` holds the ports of a Bundle's domain entry and `methods` holds its methods. Either field is empty when the entry matches all of them. The flag `ports_truncated` is `true` when a long list of ports was cut. These fields belong to the Activity Feed events `ccr_agent_proxy_rule_created` and `ccr_agent_proxy_rule_updated`. Detail fields such as `methods` are also empty, regardless of the change, when the organization uses a customer-managed encryption key or couldn't be checked for one. The Claude Tag API is a Claude Enterprise beta.